A product owner at a travel booking site has a meeting in an hour and keeps wondering why visitors behave the way they do on the search pages. He would like to simply ask, in ordinary sentences, in the Claude conversation he already has open.

Contentsquare's plugin in the Claude marketplace is aimed at this. Its listing says, "Quickly understand everything your users are doing and why, directly from Claude," and it invites people to "Ask Claude natural language questions about your analytics." Contentsquare is an experience analytics platform for digital businesses. After adding the plugin through the marketplace's "Add to Claude" link, the product owner can phrase his question about visitor behavior in plain language and put it to Claude.